# Questions developers ask about the Claude Code HIPAA settings example

These answers concern `settings-hipaa.json`, the sample in the anthropics/claude-code repository that an organization deploys as `managed-settings.json`.

**Which hosts can a sandboxed command reach?**
Only the hosts that the organization lists. The list is `sandbox.network.allowedDomains`, which ships with placeholder hosts to be replaced by the organization's Git host and package registry.

**What if the Git host or registry is internal?**
It then has to appear in `NO_PROXY` and `no_proxy` as well. If it doesn't, the sandbox forwards those requests to the corporate proxy.

**Are the Yarn and Bun configuration files hidden?**
No. As shipped, the example doesn't hide `~/.yarnrc`, `~/.yarnrc.yml` or `~/.bunfig.toml`, since Yarn and Bun can't start when those files are hidden.

**Where should registry tokens go, then?**
They belong in the hidden variables. The organization should also check its computers to make sure that none of those three files holds a token.

**How long is local session data retained?**
The file sets a 30-day retention period as shipped. An organization sets `cleanupPeriodDays` to its own retention period before deploying.

**Can the file be treated as finished once it is deployed?**
The example's README recommends the files as a sample to start from. It warns: "Your organization is responsible for deciding what its own environment needs and for confirming that its configuration meets those needs."